**Authenticating the calls that save EFS buckets and keys**

To tell Anthropic which Cloud Storage buckets and encryption keys to use for Enterprise Frontier Safeguards (EFS, beta) on Google Cloud, a platform calls the Admin API while signed in with admin access. Sign-in happens in the `ant` CLI, which yields an access token that is exported as `ANTHROPIC_AUTH_TOKEN`. Expect the token to last only a short time; the response to a 401 error is to repeat the export. Substituting a Console Admin API key doesn't work for these saves.